**Does creating an "External Storage" make a bucket for me?** *I'm new to Enterprise Frontier Safeguards, and the name sounds like Anthropic provisions storage on our behalf.*

It doesn't create a bucket. In the Admin API, an External Storage is Anthropic's record of your bucket, and the bucket itself lives in your own cloud account. Enterprise Frontier Safeguards (EFS), which is in beta, offers customer-owned storage, which keeps a workspace's Sealed Safety Data in a bucket that you own. Registering an Amazon S3 bucket through the Admin API tells Anthropic which bucket you plan to use, and the result is that record. You still create the bucket, its KMS key and the IAM roles in your AWS account.